`schema: "hillclimb/v2"` is the top-level field that marks a hillclimb `state.json` file as following version 2 of the state schema. Hillclimb is eval report tooling for Claude Platform, and `state.json` carries data from its adapter to its report renderer. The dialect is JSON, field names are written in `snake_case`, and arrays preserve their order.

```ts
{
  schema: "hillclimb/v2",
}
```